Settings such as `diarization`, `profanity_filter`, `output_format`, `timestamps`, `channel_separation`, `word_time_offsets` and `language` all belong in one place when transcribing a single file synchronously with Zoom Scribe: the `config` field. That field is mandatory, and so is `file`. Together they make up the required shape of a fast-mode call to `POST /transcribe`, as described in the Scribe skill of the partner-built Zoom plugin kept in the anthropics/knowledge-work-plugins repository.